A volunteer coordinator for a cleanup effort is staring at permit rules from several government bodies, each asking for different things, and cannot see how to turn them into applications. Anthropic's case study on the Tahoe Lead Removal Project describes a group in the same position, facing seven regulatory agencies over the removal of lead cables from Lake Tahoe. The case study reports two uses of Claude. First, the group generated environmental reports with Claude that were used in the permitting process across the seven agencies. Second, Claude helped synthesize those agencies' requirements into comprehensive permit applications, which demonstrated that removal was feasible. Organizer Evan Dreyer said Claude "helped us decode bureaucracy across 7 agencies, lawsuits, and environmental reports."